**`GET /v1/organizations/academy/enrollments`**

This Admin API endpoint on Claude Platform returns Claude Academy enrollments, the records of members signing up for courses. It lists the enrollments of current members that count toward your organization, which has to be a Claude Enterprise organization. Every parameter it accepts is optional, so the bare request is valid:

```http
GET /v1/organizations/academy/enrollments
```

Parameters for sorting, page size, pagination and time filtering can be added when needed.